Ingrid administers a few Ubuntu workstations for a robotics lab. The researchers want Claude Code's shell commands kept from writing to arbitrary folders or contacting arbitrary servers, and they ask her what the machines need first.

That feature is Bash sandboxing in Claude Code. On Linux and WSL2 it depends on two programs that the Linux sandbox uses: bubblewrap and socat. On Debian or Ubuntu, one command installs both:

```bash
sudo apt-get install bubblewrap socat
```

After the install, each researcher restarts Claude Code.

Because the workstations run Ubuntu, Ingrid has one more thing to watch. AppArmor on Ubuntu can stop bubblewrap from starting. If the **Dependencies** tab of the `/sandbox` panel in Claude Code reports Ubuntu's AppArmor restriction, she needs to fix that restriction.